Changing the bytes of a Claude Managed Agents webhook body breaks its MAC, the authentication code behind the signature, even when the JSON still means the same thing. Frameworks that re-serialize JSON cause exactly this change; Express `.json()` and Flask `.get_json()` are two examples. Keep such parsing away from the verification step and give `client.beta.webhooks.unwrap()` the raw request body, which a Python Flask handler obtains with `request.get_data(as_text=True)`.